**Q: One of our gaps is past its due date, but the claude-for-legal tracker isn't supposed to call it overdue. What would cause that?**

The likely cause is an unverified rule. The gap-surfacer skill in the regulatory-legal plugin of Anthropic's claude-for-legal repository tells Claude: "Never classify a gap as Overdue on an unverified rule." The 🔴 Overdue label means "we missed a binding deadline," and when a rule's status is unverified, its deadline may not be binding.

A rule counts as unverified when the upstream policy-diff skill set `status_verified: false` on the tracker entry because it could not confirm the rule is in force. It also counts as unverified when it is more than 12 months old or past its applicability date with no confirmation that it is still current.